`vaults/` holds the vault declarations of an `ant apply` project. Each is a YAML file describing a Claude API vault through `display_name` and, optionally, `metadata`, and no other fields. Mind the version of the `ant` CLI: `ant apply` itself works from 1.30.0, but vault files need 1.34.0 or later. A minimal file has one line:

```yaml
display_name: Review vault
```